**Hosted MCP servers and OAuth bearer tokens**

Hosted MCP (Model Context Protocol) servers such as `mcp.notion.com` and `mcp.linear.app` expose a third-party service's capabilities to an agent in Claude Managed Agents. They typically require OAuth bearer tokens. The service's native API keys are usually not what these servers accept, because MCP authentication and REST API authentication are different systems. The credential stored in a Managed Agents vault for such a server should therefore be a token meant for the MCP server.